Clinical Trial Forecast, a Claude Science skill from Anthropic, works from files the user supplies. The first kind is ClinicalTrials.gov records in API v2 JSON format. The record of the trial being forecast is required, and records of similar trials and of other drugs in the class go with it. The second kind is documents: papers, protocols, analysis plans and regulatory reviews, as text, Markdown or HTML. A run accepts PDF and Word files but cannot search them.